**Worked example: comparing six open-source charting libraries**

Suppose a team wants one report on six charting libraries: license, maintenance activity and feature set for each. The six investigations don't depend on one another, which makes the job a fit for a multiagent session in Claude Managed Agents (beta). This Python SDK code builds a coordinator that delegates to copies of itself. `client` is the SDK client, which sends the `managed-agents-2026-04-01` beta header automatically, and `env` is an environment created earlier.

```python
agent = client.beta.agents.create(
    name="Library evaluator",
    description="Evaluates software libraries. A copy can be spawned to own one library.",
    model="claude-opus-5-6",
    system="You evaluate software libraries. When a request splits into independent sub-questions, delegate each to a copy of yourself, one self-contained task per copy, then verify and combine their reports. When a request needs dozens of sources read, start a workflow run that reads them in parallel and combines the findings.",
    tools=[{"type": "agent_toolset_20260401",
            "default_config": {"permission_policy": {"type": "auto"}},
            "configs": [{"name": n, "enabled": True} for n in ("web_fetch", "web_search")]}],
    multiagent={"type": "multiagent_20261001",
                "subagents": {"type": "enabled", "predefined_agents": [{"type": "self"}]},
                "workflows": {"type": "enabled"}},
)

session = client.beta.sessions.create(
    agent=agent.id, environment_id=env.id, async_tools={"type": "enabled"},
    budget={"type": "limit", "max_list_cost": {"amount": "2500", "currency": "USD"}},
)
```

Four choices matter here. The `configs` list turns on `web_fetch` and `web_search` by name, since the evaluation depends on the web. The `multiagent` block places `{"type": "self"}` under `subagents.predefined_agents`, which permits delegation to copies. The `system` prompt spells out the pattern: one self-contained task per copy, followed by verification and synthesis.

The last choice is the spending limit. `amount` is a string counted in cents, so `"2500"` caps the session at $25.00. Any workflow runs the agent starts count against that same cap.

The client writes no orchestration code. It creates one session and reads one stream, and the coordinator decides when to delegate.